**Giving Claude today's date in a web search example**

An application can tell Claude the current date by writing it into the system prompt each time a request is built. In Python, a single line within an f-string does the job:

```python
from datetime import date

date_line = f"""Today's date is {date.today().strftime("%B %d %Y")}"""
```

That line appears next to instructions about when to use a simulated `web_search` tool, in a Claude API example where `claude-haiku-5-5` chooses for itself whether to call the tool. The example belongs to the "Tool choice" notebook in the Claude Cookbook, published May 15, 2024.